A plain exception raised by a tool function in the Anthropic Python SDK, meaning any exception other than `ToolError`, has two effects. The SDK sends the exception's `repr()` to the model as a text error, and it logs the exception.

```py
raise ValueError(f"Invalid URL: {url}")  # repr() sent as a text error, and logged
```

A plain exception cannot carry content blocks such as images. For a deliberate error response, the tool raises `ToolError` from `anthropic.lib.tools`, which accepts content blocks and is not logged.